An accountant's assistant helping a small candle maker needs to know which PayPal number to set beside each QuickBooks bank deposit, and how close the two must be to count as a match. The month-end-prep skill in Anthropic's small-business plugin tells Claude to use the net payout from the PayPal settlement report. That figure is `transaction_info.transaction_amount.value` minus `transaction_info.fee_amount.value`.

Claude compares the net payout to the QuickBooks deposit, and if the delta is under USD 0.50 after the fee adjustment, it is told to mark the item RECONCILED. Subtracting the fee is needed because QuickBooks often records the net deposit after PayPal fees, while PayPal's transaction report shows the gross sale amount. Comparing gross to net would always show a discrepancy equal to the fee.